A refund agent on the Claude API always starts by pulling the order that the refund request refers to. Letting the model ask for it costs a round trip: one call to request the tool, then another call after your code returns the result. Since the first step is known in advance, your code can fetch the order before the agent loop starts and include it in the opening user turn. Any lookup that a task invariably performs first is a candidate for this treatment, which is known as prefetching.